Proofs from Claude Platform's Access Transparency transparency log (beta) reach only the event fields that are serialized into log entries, called leaves. An event as served can carry more than that, and a newly introduced field stays outside the proofs until some leaf version, a definition of what a leaf contains, takes it in. One served field that is absent from all leaf versions, and so unproven, is `workspace_uuid`.